A block entry in a Claude Tag Bundle refuses Claude's requests to a named host, but it does not stop every way of reaching that host. Opening a page with Claude's fetch tool is one such way. Blocking only part of a host is less dependable and can break some tools. Block entries are a kind of domain entry, managed through the Claude Tag API, in beta for Claude Enterprise organizations only.